An accepted line followed by a rejection for the same request can appear in the Claude Tag gateway sample's authorization log. It happens when the token and the mapping pass and the service check then fails; the second line lists subject, principal and service under the reason `service_not_allowed`. Mapping failures look different and record the verified subject. If the config's control subject and `organization_principals` entries name organizations other than the agent's, the reason is `organization_not_in_config`. An agent that simply matches no entry is logged as `unmapped_subject`.